**Applying Code session retention to SSH and WSL sessions**

An administrator who sets an idle period for Code sessions in Claude Desktop on third-party (3P) will find that sessions on SSH hosts and in WSL are left alone. The `codeSessionRetentionDays` period reaches them only when a second key is `true` in that same source, on Claude Desktop 18.19841.0 or later. Deletion then happens silently, without any notice to the user, and it can't be undone by the app. That second key is `codeSessionRetentionIncludeSshAndWsl`, and taking it out or switching it to `false` ends the cleanup of SSH and WSL sessions.